**OTLP receiver requirements**

OTLP over HTTP, in both protobuf and JSON, is what a receiver must accept to take in the OpenTelemetry export from Claude Desktop on 3P, the deployment where Claude Desktop uses a third-party inference provider. Supporting only one of the two encodings doesn't meet the requirement. If the organization's monitoring platform accepts only its own format, the fix is to run an OpenTelemetry Collector that forwards to that platform.